An IANA timezone identifier such as "UTC" or "America/Los_Angeles" is one of four pieces of information that describe a Claude Managed Agents deployment's recurring schedule. The Anthropic Terraform provider's `anthropic_beta_deployments` data source returns it as `timezone`, alongside `expression`, `last_run_at` and `upcoming_runs_at`. None of the four can be set through the data source, since all are read-only attributes of the `cron` variant of `items.schedule`.